**Q: If I restart the Claude Code iMessage plugin, will it re-deliver all my old texts as new ones?**

It won't. The iMessage plugin detects inbound messages by polling the `chat.db` Messages database once a second for rows matching `ROWID > watermark`. The watermark is a marker for which rows count as new, and at boot it initializes to `MAX(ROWID)`, the highest row ID already in the database. Anything that existed before startup therefore sits at or below the watermark and isn't replayed on restart. Older messages remain reachable through history and search, which query `chat.db` directly and cover the full history.